**We operate in several countries. Where do I tell the Claude for Legal plugins which jurisdictions and regulators matter to us?**

Use the "Geographic and regulatory footprint" part of the Company Profile, the file that all of Anthropic's Claude for Legal plugins share. It has four fields. The first lists the jurisdictions you operate in, with the sample format "US (CA, NY, TX), UK, EU (DE, FR), AU, SG". The second names the primary jurisdiction, meaning where the bulk of work happens. The third records the regulators you are subject to; the template gives SEC, FTC, ICO, EDPB, ASIC and OAIC as examples and asks for "only what applies". The last field records open regulatory matters, or none.